Product, Process and Performance Descriptions guide an AI-powered workflow in the 4D Framework as taught in Claude Academy's course AI Fluency for Small Businesses. They belong to Description, which stands with Delegation, Discernment and Diligence as one of the framework's four dimensions. The lesson "Tying it all together" asks learners to build with rich Description, which defines what the system produces, the step-by-step logic it follows, and its tone, boundaries and behavior rules.